Interception without readability describes the risk when a single credential is copied from an MCP tunnel in Claude Enterprise. An outsider may pull in traffic intended for your MCP servers, and some of those requests can fail, yet the contents stay unreadable to someone who has nothing but that credential. The credential in question is the connect token. Once it has been revoked, the outsider's window lasts just as long as the token's open connections do, and it closes when they end.